A bug can be identified during review and still never appear in the output. With Claude Opus 4.8 this might happen when the model determines that the finding is below the reporting bar in its prompt, because it might obey that bar more faithfully than earlier models. Wording that can cause the withholding includes "only report high-severity issues," "don't nitpick," and "be conservative."